Primary Identifiers is one of the five core questions in the data-context-extractor skill of Anthropic's Data Analyst plugin (anthropics/knowledge-work-plugins). The wording given to Claude is "What's the main identifier for a [customer/user/account]? Are there multiple IDs for the same entity?" Claude is told to listen for primary keys vs business keys, UUID vs integer IDs, and legacy ID systems.